Deciding whether a Model Context Protocol (MCP) server may touch a file comes down to one question: does the requested path fall within one of the approved roots, meaning the folders and files granted to the server? Since the MCP SDK leaves this decision to the developer, a common approach wraps it in one function. The function accepts the path, retrieves the list of approved roots, compares the two, and answers true to allow access or false to deny it. A typical name for this helper is `is_path_allowed()`.